`client.beta().organization().rate_limits()` in the Anthropic Rust SDK reads the rate limits of the organization. This beta resource has exactly one method, `list(RateLimitListParams)`, which calls `GET /v1/organizations/rate_limits` and, when awaited, returns `Page<BetaOrganizationRateLimit>`. It offers no `update`. The SDK's `update` method for rate limits exists only at the workspace level, on `client.beta().organization().workspaces().rate_limits()`.

```rust
// params: RateLimitListParams -> Page<BetaOrganizationRateLimit>
client.beta().organization().rate_limits().list(params).await
```